Every month a veterans services department onboards new caseworkers. Their manager, Celeste, keeps a checklist item reminding herself to request Claude access for each hire by hand. She asks the tenant administrator whether that step is always needed.

It may not be. In Claude for government, a **routing rule** on the **Identity and access** page of the tenant admin portal places a new person in an organization. A person placed this way can be given a seat automatically, a seat being what entitles one person to use Claude. The tenant administrator's related task is on the **Seats** page, where a billing account's pool is divided among organizations. An organization can place people on a tier from the pool only while it holds seats on that tier.